**My Zoom Team Chat webhook handler awaits a slow job and only then replies. Anything wrong with that?**

It may time out. The Team Chat samples reference in the partner-built Zoom plugin for Claude lists synchronous webhook processing as a deprecated pattern for that reason. The old form waits for the work before responding:

```javascript
// Synchronous webhook processing (may timeout)
app.post('/webhook', async (req, res) => {
  await longRunningProcess();
  res.status(200).json({ success: true });
});
```

The recommended form sends the 200 response first and then starts the work:

```javascript
// Async processing
app.post('/webhook', (req, res) => {
  res.status(200).json({ success: true });
  longRunningProcess().catch(console.error);
});
```

In the new version, `longRunningProcess()` is not awaited, and any error it throws is logged through `.catch(console.error)`.